Four volunteers in a code-reading group want to split up the requirements of a practice shop by topic, so that nobody has to hold them all in mind. They are reading tinyshop, the made-up shop in the `pr_review` example data of Anthropic's claude-cookbooks repository, and its `RULES.md` already does the dividing. The 35 rules sit under nine headings:

- Who may do what: rules 1 and 2
- Orders: 3 to 6
- Money: 7 to 13
- Stock: 14 to 16
- Shipping: 17 to 20
- Messages: 21 to 23
- Reports and files: 24 to 27
- API: 28
- The web page: 29 to 35

Because the numbering runs continuously across the headings, each volunteer can take two or three headings and cite any rule by its number alone.